**Checking whether a fallback model served a response**

A developer who opts in to server-side fallback in the Claude beta Messages API, which retries on substitute models after the requested model declines for policy reasons, may need to know whether a fallback model served the response. The answer is in the per-iteration token breakdown, `usage.iterations`. The thing to look for in that array is whether it contains an entry of the kind `BetaFallbackMessageIterationUsage`.